**Auto mode after February 16, 2027**

Auto mode in Claude Desktop on 3P depends on the model provider's review once Claude Code's built-in safety check ends on February 16, 2027, at 10 AM Pacific Time (18:00 UTC). Sessions that receive the provider's review keep working as they did before. Where an action needs a review and none arrives, the action either waits for a user to approve it or doesn't run.